During a lunch discussion at a marketing agency that uses a Claude Team plan, an account manager named Leila wonders aloud how anyone could study the ways people use an AI product without exposing what individual users wrote. Nobody at the table has an answer.

The name she is looking for is Clio. Clio analyzes usage patterns while protecting user data, and the Anthropic Privacy Center explains how in the article "How does Clio analyze usage patterns while protecting user data?"

Leila can find it at privacy.claude.com in the Commercial Customers collection. That collection gathers privacy articles for the API, the Console, and the Team and Enterprise plans, which includes her agency's plan. The article takes up both halves of her question: the analysis of usage patterns, and the protection of user data while that analysis happens.